**`client.beta.agents.versions.list`**

`client.beta.agents.versions.list` is the Python SDK method that returns the full version history of an agent in Claude Managed Agents (beta). It takes the agent's ID. Results are paginated, and the SDK can fetch every page, so a plain loop covers the whole history. Here `agent` is an existing agent:

```python
for version in client.beta.agents.versions.list(agent.id):
    print(f"Version {version.version}: {version.updated_at.isoformat()}")
```

Each line of output shows a version number and its `updated_at` timestamp.